**Limits of the top-level `cache_control` field**

Top-level `cache_control` gives a Claude API request automatic caching with exactly one breakpoint. That breakpoint lives 5 minutes unless the field includes `ttl: "1h"`, which extends it to 1 hour.

```json
"cache_control": {"type": "ephemeral", "ttl": "1h"}
```

A single breakpoint cannot serve several stability boundaries, meaning points where content that changes rarely meets content that changes more often. Permanent tools, daily context and per-turn conversation are one example. Such prompts, and prompts needing a different TTL per block, require explicit markers.